At the launch of Claude Sonnet 4.5 on September 29, 2025, Anthropic called it the company's best model for complex agents and coding. The announcement also credited Claude Sonnet 4.5 with the highest intelligence across most tasks. Both descriptions reflect the lineup on that date, before the later launches of Claude Opus 4.5 on November 24, 2025 and Claude Sonnet 4.6 on February 17, 2026.